**Worked example: planning an upgrade of three services on the Claude API**

A team runs three services on previous Claude versions and wants each one on a current model. It has chosen Claude Sonnet 5.6 for its chat assistant, Claude Haiku 5.5 for its ticket tagger, and Claude Fable 5.2 for its drafting tool. The planning question is what to read for each upgrade.

Anthropic publishes migration guides for this purpose in the Claude Platform documentation: they address moving from earlier Claude versions to the latest models. The team starts by writing down all four that are available, namely the Claude Opus 5.6 guide, the Claude Sonnet 5.6 guide, the Claude Haiku 5.5 guide, and the guide for Claude Fable 5.2 and Claude Mythos 5.2.

Matching services to guides gives this plan:

1. The chat assistant's owner reads the Claude Sonnet 5.6 migration guide.
2. The ticket tagger's owner reads the Claude Haiku 5.5 migration guide.
3. The drafting tool's owner reads the guide whose title names both Claude Fable 5.2 and Claude Mythos 5.2, even though the team is adopting only Fable.

The Claude Opus 5.6 guide stays off the reading list, since no service is moving to that model. Three of the four guides cover the whole project.

One line remains in the plan for trouble. If any owner hits an issue partway through a migration, the team will contact Anthropic support for help, and it records that step next to each service.